**Where `permission_policy` goes for a custom tool**

`permission_policy` is added directly to the custom tool definition in Claude Managed Agents (beta), next to the tool's name and description. Java and PHP call it `permissionPolicy`, while C# and Go call it `PermissionPolicy`. If you choose `auto`, the policy in which the server allows the call, denies it, or asks you, the server relies on the tool's name and description. The description should therefore state what the tool changes. Make sure your application acts on each call's outcome before setting the policy.